**Why one model rejects changed history and another might accept it**

An edited system prompt makes earlier thinking blocks fail the prefix check, the Claude API's comparison of `system`, `tools`, and messages with what preceded each block originally. By default, Claude Opus 5.6 answers such a request with a 400 error, while Claude Opus 5.5 might reject it or let the failing blocks reach the model. Batch items in the Message Batches API differ and get no error. This model-dependent outcome applies when `thinking.block_binding.prefix_mismatch_behavior`, added by the beta header `thinking-binding-controls-2026-08-01`, is omitted or sent as `null`.